Marisol runs a two-person interior design studio and already does much of her planning in a Claude chat. Every new client means a contract to prepare, a signature to collect and a PDF to file, and she would like that paperwork to happen in the same conversation.

Lumin, a plugin listed on the Claude marketplace at claude.com/marketplace/plugins/lumin, is meant for this kind of work. Its listing describes it as "Contracts, templates, e-signatures and PDFs, all handled in Lumin from your Claude chat." Once Lumin is connected to Claude, a user can create agreements, send them for signature and track them through to completion. Marisol would open the listing, choose Add to Claude, and then take each client agreement from its creation to its final signature inside the chat.